By launch day of an enterprise Claude Cowork rollout, users should already know that there is an app to install, which is why admins plan their communications ahead of time. Admins also settle how the software reaches each machine: either the organization pushes it through MDM, or users install it themselves. The software in question is the Claude Desktop app.